**An alternative to copying the compartment ID from the Console**

Opening the Data retention page in the Claude Console is one way to get the identifier that permits a workspace to use a workspace-limited AWS KMS key. A developer who prefers an endpoint can obtain the same value by retrieving the workspace. The identifier, called the compartment ID, then goes into the key policy of the customer-managed encryption key (CMEK). The endpoint is Get Workspace, and the field to read is `compartment_id`.